**Finding which feature caused the rejection**

A contract-drafting tool marks five blocks for caching, and its server-stored conversation request fails. The developer wants a handler that identifies the cause.

On message threads (Messages API beta, header `message-threads-2026-08-12`), a 400 with code `thread_unsupported_request` may include `error.details.unsupported`:

```json
"details": {
  "error_code": "thread_unsupported_request",
  "unsupported": ["cache_control"]
}
```

The values are:

- `cache_control`: more than 4 breakpoints, as here.
- `context_management`: context management or compaction that threads don't support.
- `fallbacks`: the request sets `fallbacks`, which the organization can't use with threads.
- `hipaa`: the organization has HIPAA readiness enabled.
- `inference_hooks`: the organization has Inference hooks turned on.

Only one condition is named even when several apply, so fixing it may expose another. The API can add values too. For any value the handler doesn't recognize, send the full conversation without `thread`.